**Claude is pretty eager in my Claude Code project: it starts threads right away, posts constantly, and opens PRs before I've looked. How do I rein it in?**

Tell it in the project conversation. You can say how many threads (the parallel sessions for your tasks) to run at once, when to post updates, and when to open pull requests. For example:

- "Propose threads and wait for my go-ahead before starting them"
- "Reuse an existing thread for follow-ups in the same area"
- "Only post when something finishes or is blocked"
- "Don't open a pull request until I've seen the plan"

Claude saves such preferences to project memory and follows them in later cloud threads, as instructions rather than enforced settings. Projects are in public beta on Pro, Max, Ultra, Team, and Enterprise plans.